**Help desk card: "the API won't change my Bundle"**

Hand this card to anyone who fields questions about the Claude Tag API (beta, Claude Enterprise organizations only). It covers requests to change a Bundle's instructions, repositories, plugins, credentials, or domain entries.

**First, ask for `error.details.error_code`.** Four Bundle error codes exist, and all share status `400`, so the status alone won't separate them: `bundle_on_call`, `bundle_attachment_not_supported`, `cmek_operation_unsupported`, and `cmek_not_ruled_out`.

**If the caller says `bundle_on_call`:** The message reads `bundle_id: the on-call bundle is edited in claude.ai`. The Bundle is part of the organization's on-call setup. Direct the caller to claude.ai, and explain that even resending identical values gets refused.

**If the caller says `bundle_attachment_not_supported`:** The Bundle has an attachment that the API doesn't support editing. Examples are an environment, a project, a member's account, a member's one-to-one chat with Claude, the organization, or an Enterprise Grid as a whole. No-op requests fail here too. Ask whether the goal is only to delete a credential, because the API still allows that. Anything else happens in claude.ai.

**If the caller says `cmek_operation_unsupported`:** The organization uses customer-managed encryption keys (CMEK) and tried to add a repository or plugin, or to add or update a credential or domain entry. The caller will see one of these messages:

```text
{field}: entries cannot be added through this API for an organization that uses customer-managed encryption keys
```

```text
this API stores no {credential or domain} for an organization that uses customer-managed encryption keys
```

Send the question to the Anthropic account team, which can say what the organization is able to change.

**If the caller says `cmek_not_ruled_out`:** The same changes are blocked, and the account team is again the contact.